Fatima is new to giving Claude multi-step jobs for her small translation agency and wants a say before it visits an unfamiliar site or picks up a tool it hasn't used. She switches to the more cautious setting, then notices Claude ran one Google Drive action with no prompt.

She chose the right setting. In the **Manual** permission mode of unified Claude, where chat and Claude Cowork share one conversation, Claude asks before using new tools or opening new sites. The unprompted action reflects an exception: tools of a connected app (connector tools) that she set to **Always allow** can still run without asking, even in Manual.

On web or desktop, the mode is changed by clicking **Manual** or **Auto** at the bottom of the message box. Manual is the default on Enterprise plans, except in the Cowork side panel in Chrome.